**I assumed I'd have to write my own orchestration loop to make one Managed Agent delegate to others. Which API turns an agent into a coordinator?**

No orchestration code is required. In Claude Managed Agents (beta), you pass the `multiagent` parameter to `client.beta.agents.create` when creating the lead. The block has `"type": "multiagent_20261001"` and two separate sub-blocks, `subagents` and `workflows`, each set to `"type": "enabled"`. In Python:

```python
multiagent={"type": "multiagent_20261001",
            "subagents": {"type": "enabled", "predefined_agents": [{"type": "self"}]},
            "workflows": {"type": "enabled"}},
```

`subagents` covers delegation to threads, each with its own isolated context, and `{"type": "self"}` means copies of the lead. `workflows` covers workflow runs, which suit work with many pieces. The coordinator receives delegation tools automatically, and your client still creates one session and reads one stream.